# Walkthrough: renaming a CI service account after a team changes its name

The research team is now called "insights", and it wants the service account `research-ci` renamed. Its Claude API setup came from the Anthropic Terraform provider's team example, based on `organization/federated-ci` in `anthropics/terraform-provider-anthropic`. That example defines `anthropic_workspace`, `anthropic_service_account`, `anthropic_workspace_service_account`, `anthropic_federation_issuer` and `anthropic_federation_rule`. The last two let GitHub Actions workflows act as the account without a stored credential.

**The edit.** Only `name` and `description` change:

```hcl
resource "anthropic_service_account" "ci" {
  name        = "insights-ci"
  description = "Deploys the insights team's agents from CI."

  lifecycle {
    create_before_destroy = true
  }
}
```

**What a rename does.** A new name replaces the account. While a federation rule still targets the old account, the API won't archive it, so the `lifecycle` block must stay.

**Where the new account's access comes from.** A service account carries no abilities of its own. They come from workspace memberships and from the rules that target it, and both of those resources refer to `anthropic_service_account.ci.id`. A token is limited to what the rule's `oauth_scope` and the account's `organization_role` both permit. The block above leaves out that optional role, so it is `developer`.

**Who applies it.** The team's workflow can't. Its rule has the `workspace:developer` scope, which covers resources inside the workspace, and these five are organization resources. An organization admin signs in with `ant auth login --profile admin --scope org:admin` and applies through the default provider block. No aliased block is required unless the configuration also manages Managed Agents resources in an already existing workspace.